A TypeScript developer who already holds a plain JSON schema, perhaps from a file or an OpenAPI spec, can get schema-conforming responses from the Claude API without adding Zod to the project. Structured outputs, the feature that makes Claude's response follow a supplied schema, read the schema from `output_config.format`. In the Claude TypeScript SDK, the function that wraps a plain schema for `client.messages.parse()` is `jsonSchemaOutputFormat()`, which lives in `@anthropic-ai/sdk/helpers/json-schema`.

```typescript
import { jsonSchemaOutputFormat } from "@anthropic-ai/sdk/helpers/json-schema";

// client is an Anthropic instance; schema holds the plain JSON schema
const response = await client.messages.parse({
  model: "claude-opus-5-6",
  max_tokens: 1024,
  messages: [{ role: "user", content: "Extract the email: John Smith (john@example.com)" }],
  output_config: { format: jsonSchemaOutputFormat(schema) }
});
console.log(response.parsed_output);
```